Finding out whether Zoom's encoder, `zTscoder.exe`, is active means searching the Windows process list by name. The partner-built Zoom plugin's local recording example includes `<windows.h>` and `<tlhelp32.h>`, then prepares an entry and a snapshot:

```cpp
PROCESSENTRY32 entry;
entry.dwSize = sizeof(entry);

HANDLE snapshot = CreateToolhelp32Snapshot(TH32CS_SNAPPROCESS, 0);
```

`Process32First` loads the first entry and `Process32Next` each following one, and every `entry.szExeFile` is compared with the wanted name. `CloseHandle(snapshot)` releases the snapshot whether a match is found or not. The example packages this as `bool IsProcessRunning(const std::wstring& processName)`.